Mei designs the interface of a travel-planning assistant. Its menu of abilities currently shows entries like `weather_current`, which testers find cryptic. Her first idea was to maintain a lookup table of friendlier labels in the front end.

A Model Context Protocol (MCP) tool definition, returned by the `tools/list` request, already separates these concerns. The `title` field is a human-readable display name that clients can show to users. The `description` field is the longer text: a detailed explanation of what the tool does and when to use it.

```json
{
  "name": "weather_current",
  "title": "Weather Information",
  "description": "Get current weather information for any location worldwide"
}
```

In this excerpt of a definition, Mei's menu can display "Weather Information" from `title`. The `name` value remains the identifier used when the tool is executed.